**An endpoint security report when Claude Code starts on Linux**

Endpoint security may report that Claude Code wrote to its own process memory during startup. On third-party (3P) installs of Claude Desktop that don't use the Admin Console, this is the behavior that v19.28495.1 brought on 2026-12-15, and it should be allowed for Claude Code. It happens a single time per start, in WSL and on Linux SSH hosts. The path being written is `/proc/self/mem`.